**Starting a slow job while an MCP connector call is open**

In one response, Claude directly calls a fast custom tool and a slow one, and an MCP connector call or server tool call is left without a result. The application can still begin the slow job as an async call on the Claude Messages API. It sends a single `user` message that answers every `tool_use` block: a final result for the fast tool, and a `tool_result` with `status: "running"` for the slow one. The message carries only `tool_result` blocks, and any wait call is answered without delay. This is the handling for `stop_reason` `tool_use`.